**Why Claude Code asks about each file of a new mod**

When you ask Claude for a mod in `default` or `acceptEdits` mode, Claude Code prompts for approval of each file ahead of its creation. The cause is the destination: Claude writes the mod, an event-handling plugin, into a protected path called the session's mods folder. That folder is `~/.claude/dev-mods/` plus the session's ID, and the mod sits in its own subdirectory, so a git branch mod ends up at `~/.claude/dev-mods/<session-id>/git-branch/`. Mod creation requires Claude Code v2.1.287 or later.